A running call in async tools on the Claude Messages API survives a new message from the user. A call is running once the application has answered it with a `tool_result` whose `status` is `"running"` and hasn't yet sent the final result. If Claude has ended its turn and the user writes again before any result is ready, the application sends the user's message as usual. The call stays running, and its result is still sent later under the original `tool_use_id`.